An engineering calculator app has Claude run short scripts to check beam load math. No request involves the web. The developer's cost spreadsheet counts only tokens and treats a script lasting a few seconds as negligible.

Two corrections apply to the Claude API's code execution tool, which runs commands in a sandboxed container. First, when the request includes neither `web_search_20260209` nor `web_fetch_20260209` (or later versions), the tool is billed by execution time. That time is tracked separately from token usage, so it needs its own column.

Second, execution time has a minimum of 5 minutes. The spreadsheet should budget with that floor in place of the few seconds a script takes. The resulting time counts against the organization's 1,550 free hours per month, and only usage past that allowance is charged, at $0.05 USD per hour, per container.